Before adding another MCP tunnel stack in Claude Enterprise, check what the existing install is called. If it goes by `mcp-tunnel`, don't touch it and don't reuse the name, since doing so risks replacing the running stack. Pick something distinct, such as `mcp-tunnel-3`. Wherever a setup step or a later command says `mcp-tunnel`, use the distinct name when you're working on the new install, and on that install alone.